Anders tried to delete an abandoned Claude Code prototype with `claude rm`, and Claude Code refused because the session's worktree, its separate working copy, has commits that were never pushed. He is sure he doesn't want them.

Claude Code offers a retry for each of two refusals when removing a background session:

```bash
claude rm <id> --discard-unpushed <commit>@<worktree-id>
claude rm <id> --force-remove-worktree <worktree-id>
```

The first applies after a refusal over unpushed commits. It tries again to delete the session and discards its worktree, and it requires v2.1.260 or later. The second applies after Claude Code refused because it couldn't remove the worktree. It tries again and removes the worktree directory anyway, and it requires v2.1.268 or later.

In both cases the command should be copied from the `claude rm` message that offers it. Anders copies the `--discard-unpushed` line from his refusal message and runs it.